# Reevaluations and impairments in TRES Finance

Inventory lots are the acquired quantities of an asset that cost basis is computed from. According to the tres-cost-basis skill in the TRES Finance plugin for Claude Code, a reevaluation adjusts the fair market value (FMV) of inventory lots at a specific point in time. An impairment is the special case in which FMV drops below cost.

Both are created with one mutation, `createReevaluation`. It accepts a list of `ReevaluationObjectType` objects and returns `reevaluationIds`.

```graphql
mutation CreateReevaluation($reevaluations: [ReevaluationObjectType]!) {
  createReevaluation(reevaluations: $reevaluations) {
    reevaluationIds
  }
}
```

```json
{
  "reevaluations": [
    {
      "unitPrice": "45000.00",
      "timestamp": "2024-12-31T23:59:59Z",
      "assetClassId": 1,
      "currency": "USD",
      "isImpairment": false
    }
  ]
}
```

The `isImpairment` field separates the two kinds. A value of `false`, as above, records a standard mark-to-market reevaluation, and `true` records an impairment write-down.

Creation has an effect on the ledger beyond the reevaluation record: TRES Finance also creates a manual transaction that represents the adjustment. The skill instructs Claude to inform the user of this side effect and always to confirm with the user before executing the mutation. Removing the record later with `deleteReevaluation(reevaluationId)` takes the associated manual transaction out of the ledger as well.

Existing records are read with the `reevaluation` query. The skill calls it with `limit`, `offset`, `assetClassId_In` and `ordering: "-timestamp"`. Each result includes `unitPrice`, `currency`, `isImpairment` and the asset class, along with `appliedCostBasis`, which holds `totalCost`, `revaluedCostAdjustment` and `internalAccount`.